A systems engineer at a logistics company tried two versions of his feature rules for the Claude Office add-in. The first had a missing bracket and the build refused it. The second had a misspelled effect, and the build printed a message but did not reject the value. He wonders why the two mistakes were treated so differently.

The manifest build script in the `claude-for-msft-365-install` plugin checks `access_policies`, the JSON list of allow and deny statements, at two levels. A value that isn't valid JSON is rejected. A value that parses but contains a statement outside the statement grammar only draws a warning for that statement. This one is valid JSON, so it is warned about rather than rejected, because `effect` must be `"allow"` or `"deny"`:

```json
[{ "effect": "block", "action": "thumbs" }]
```

The add-in silently drops such a statement, so he should fix the warning before shipping.